**Q: With the Zoom Cobrowse SDK, where does my customer page get the code the customer gives to the rep? And can the page tell when the rep has connected?**

Both come from session events. The customer support co-browsing guide in the Zoom plugin (anthropics/knowledge-work-plugins) registers two listeners on the `session` object delivered by `ZoomCobrowseSDK.init`. On `pincode_updated`, the page shows `payload.pincode`, which is the PIN the customer shares with the support agent. On `agent_joined`, the page notifies the customer that the agent is now viewing their screen. In the code, `pin-code` and `pin-display` are elements of the page's support widget, and `showNotification` displays the message.

```javascript
session.on("pincode_updated", (payload) => {
  document.getElementById("pin-code").innerText = payload.pincode;
  document.getElementById("pin-display").style.display = "block";
});

session.on("agent_joined", () => {
  console.log("Support agent connected");
  showNotification("Agent is now viewing your screen");
});
```